The glossary for a subtitle-translation service is supposed to be fixed, yet a log shows that a home-built tool appended three terms to the file. The developer wants to know whether other translation jobs will now pick up those terms.

They will not receive them from the store. The agent runs in a Claude Managed Agents self-hosted sandbox (beta), and the glossary is a memory store attached with `access: "read_only"`. That setting makes the `write` and `edit` tools refuse changes in the store's directory. It does not block changes made through `bash`, or through a custom tool or MCP server that you serve from the sandbox. Those writes succeed on the local copy only. The worker, which downloads stores into the sandbox and syncs them, never uploads from a read-only directory, so the three terms never reach the store.